"Which part of this plugin refreshes my morning numbers page, and what is the page called?" A shift supervisor asks this after his plant installs Claude for Manufacturing. The plugin's Operations dashboard, a page in the Claude artifact store that is updated in place, always carries the fixed title `<Site>: Operations Command Center`. At a site named Fairview, that reads `Fairview: Operations Command Center`. Only one skill publishes it, `morning-plant-pulse`, so running any other skill in the plugin does not publish that page. The dashboard stores its history as `pulse_days` records, one per production day, and their format is defined in `contracts/pulse-day-record.md`. The title matters in practice, because when no stored URL works the skill finds the dashboard again by matching that title exactly.